**Q: Can marketing-claims-review (claude-for-legal, product-legal plugin) clear the visuals in our ad as well as the text?**

It can't. The skill reviews words only and does not review design or imagery. There is one related instruction: if an image implies a claim, the skill tells Claude to flag it. The example it gives is a competitor's logo with a red X through it. An implied claim, in the skill's terms, is one that isn't stated outright but that a reasonable reader infers. Flagging is where Claude's part ends, because the skill holds that visual review is a human judgment, so a person still needs to look at the creative.